**How to find an Accor hotel room with the ALL Accor plugin for Claude**

ALL Accor, a plugin in the Claude marketplace, searches and books Accor hotels. The steps below follow what its listing says a user can do.

1. **Add the plugin.** Its page, claude.com/marketplace/plugins/all-accor, carries an "Add to Claude" link.
2. **Describe the stay.** The listing's instruction is to describe the desired experience in the ALL Accor app using Claude. Requests are written in ordinary language. The listing offers two samples, one built around mood and place ("romantic spa hotel in Paris") and one built around timing and price ("budget stay tonight under €150").
3. **Name the hotel, if one is already chosen.** A traveler who wants a specific Accor property can give its name and see which rooms are available for the dates of the trip.
4. **Compare and look around.** The listing says users can compare options and explore the surroundings.
5. **Book.** Booking takes place on ALL.com.

Three tools, meaning named operations that the plugin makes available to Claude, come with ALL Accor. They are `search_best_hotel_rates`, `search_hotel_by_name` and `get_hotel_offers`.